A huge single-cell dataset takes a long while to load, and Mei doesn't want to wait for it again at each step of her analysis on the institute's Slurm cluster.

Claude Science has an answer for clusters connected with remote control, its one-command HTTPS connection. Mei asks Claude to run the chat's code in one Slurm job, which keeps the data loaded between steps.

The convenience draws on her cluster allocation. The job keeps using it until one of two things happens: the job has been idle for half an hour, or it reaches its time limit. That limit is 8 hours unless she asks for a different one. If Mei expects a longer working session, she asks Claude for a different time limit, and a break of half an hour with the job idle ends its use of her allocation.